An inventory-forecasting service lets retailers ask Claude questions through Amazon Bedrock's `bedrock-runtime` endpoint. Its AWS account is opted in to zero data retention (ZDR) for eligible end customers, and the developer wants Bedrock itself to refuse any model that would keep requests or responses, in place of a hand-maintained allowlist.

The account's retention mode `none` does that blocking. After checking her models and noting the current mode, she sets it with the AWS CLI:

```bash
aws bedrock put-account-data-retention --mode none --region us-east-1
```

This changes `bedrock-runtime` only, since `bedrock-mantle` has a separate setting. She does the step in each AWS region that she uses. Two cases go to the Anthropic account team first: an account or project serving Claude Fable, where the mode must stay as it is, and one set up for Enterprise Frontier Safeguards.